**Is `/escalate` in Anthropic's Customer Support plugin only for sending bugs to engineering?**

Engineering is one of three audiences. The `/escalate` command packages an escalation for engineering, product or leadership, and the package includes full context, reproduction steps and business impact.

The plugin's README gives this illustrative prompt:

```
/escalate API returning 500 errors intermittently — 3
Enterprise customers reported this week
```

In that example, which does go to engineering, Claude pulls ticket history, identifies the affected accounts, structures the reproduction steps, assesses business impact and generates a structured escalation brief.